In the Claude Compliance API, `browser_sign_in_code_lookup_enabled` is the `type` of an update that tracks one browser setting. That setting lets an organization's members have Claude find one-time sign-in codes and offer them for approval in its browsers. The update is an entry in the `updates` array of a `ClaudeOrganizationSettingsUpdated` activity, retrieved with `GET /v1/compliance/activities`. It gives the state after the change in `current_value` and the state before it in `previous_value`, each a boolean or null.